A code-review bot running on Claude Sonnet 5.6 lets users pick a different consulting model halfway through a thread. The first request after each switch comes back as a 400, although the new model is a valid choice.

The bot uses the Claude API advisor tool (beta `advisor-tool-2026-03-01`), which lets the request's model consult an advisor model. Changing that tool's `model` or `caching`, or removing it, counts as an edit to `tools`. Such an edit invalidates the thinking blocks already in the conversation history.

Where the history-editing check is enforced, that request returns a 400. The check applies to every account on Claude Opus 5.6, Claude Sonnet 5.6, Claude Fable 5.2 and Claude Mythos 5.2. The bot can apply switches only to new threads, or set `thinking.block_binding.prefix_mismatch_behavior` to `"drop_block"` (beta `thinking-binding-controls-2026-08-01`) on that request and all later ones.